**Keeping state apart for each engagement in a Zoom Contact Center web app**

A Zoom Contact Center web app can hold its notes and form drafts separately for each engagement instead of sharing one set across all of them. A worked JavaScript version of this design ships with Claude's partner-built Zoom plugin, which helps plan, build and debug Zoom integrations and lives in the GitHub repository anthropics/knowledge-work-plugins. To find it, open the plugin's contact-center skill and go to `skills/contact-center/web/examples/app-context-and-state.md`, where the example carries the title "Engagement-Aware State".